A founder of a small furniture company spends much of her working day in Claude and has an investor meeting coming up. She wants to make the slides there, send them out, and afterwards find out whether anyone actually looked at them.

The Pitch plugin in the Claude marketplace addresses that whole sequence. Its listing, at claude.com/marketplace/plugins/pitch, sums it up in one line: "Create, edit, and share presentations, then see who engaged with them." For her, that means the drafting, the revisions, the sending and the follow-up on engagement are all covered by one plugin used from Claude. To get started, she opens the Pitch listing page and selects "Add to Claude," which opens in a new tab.